# Troubleshooting: Claude Code edited files after I ran `/plan`

**Symptom.** You typed `/plan` in the terminal, expecting edits to wait for approval, and Claude changed files while it was still planning.

**Likely cause.** Your session shows plans in a sidebar. Claude Code v2.1.346 and later can open one for `/plan`, provided that the session starts in fullscreen mode and the terminal has at least 110 columns. In such a session, `/plan` doesn't change the permission mode, which is the setting that controls what Claude does without asking. Asking in the terminal for "a plan" or for "plan mode" doesn't change it either. If you were in `acceptEdits`, for example, Claude kept that mode's permission to edit files throughout planning.

**Fix for one session.** Request plan mode at launch:

```bash
claude --permission-mode plan
```

**Fix for all sessions.** Remove the sidebar by disabling the built-in mod named `cc-plugin-plan`:

1. Start a session that has the sidebar.
2. Run `/plugin`.
3. Search the **Built-in** tab for `cc-plugin-plan`.
4. Disable it.

From then on, both `/plan` and `Shift+Tab` take you into plan mode again.

**What plan mode still allows.** Plan mode usually blocks edits made through Claude's file tools until you approve the edit or the plan. A shell command that runs during planning can still change your files. If your session never had the sidebar, such a command is a possible explanation for the changes you saw.